**Worked example: one engineer's route through the Frontier Deployed Engineer Residency**

Consider a hypothetical engineer at a company that is an Anthropic enterprise customer. The company is looking at the Frontier Deployed Engineer Residency, a program in Anthropic's Claude Frontier Academy.

*Checking the fit.* She is a hands-on software engineer whose fundamentals are strong. She has a record of building with large language models (LLMs), and she has helped colleagues adopt AI. Those traits match the profile Anthropic gives for the program.

*Mapping the stages.* If admitted, she would face three stages: an intensive lasting 4 days, a residency lasting 12 weeks, and an assessment for the credential.

*The longest stage.* During the 12 weeks she would lead a Claude deployment at her own company. She would receive cohort-based mentorship along with support from Anthropic engineers.

*A way of working to apply.* Anthropic says the engineers who drive the most value share a set of habits. Applied to her deployment, they would look like this:

1. She chooses a problem that is worth solving.
2. She builds on her company's own systems and data.
3. She gets the work through security review.
4. She changes how the teams around her work.
5. She teaches others, so the skills spread through the company.

*The intended result.* Anthropic's goal for the Residency is agentic systems that change how a business runs. For her company, that could be a faster, redesigned process, or it could be a new product or service.